Circle Skills is a plugin listed in the Claude marketplace on claude.com, pitched at developers who want to ship stablecoin apps faster. Its listing describes the contents as best-practice skills in four areas: USDC payments, cross-chain transfers, wallets and smart contracts. Alongside those skills, the plugin brings Circle's MCP server, which the listing says supplies real-time guidance on SDKs and documentation.